Working with customer support issues from Claude is covered by five tools in one Claude Marketplace integration. `search_issues` handles searching, `get_issue` and `get_issue_messages` retrieve an issue and its messages, `create_issue` creates an issue, and `update_issue` updates one. These five belong to the Pylon integration, whose marketplace description reads "Search and manage Pylon support issues," and they account for half of the tools that it provides.